**`/steward +` bot names on Bitbucket and Azure DevOps**

`/steward +` and a name adds a review bot whose comments Claude skips during a Claude Code watch, meaning Claude's ongoing work on a pull request. The name to type differs by host:

* **bitbucket.org**: the bot's display name, with spaces and punctuation taken out. In a public repository, the bot also has to be a default reviewer.
* **Bitbucket Data Center**: the name that ends the web address of the bot's profile.
* **Azure DevOps**: the bot's sign-in email address or its account ID.

A limited watch doesn't support adding a bot.